**Questions developers ask about the Access Transparency transparency log**

The transparency log is a beta, append-only Merkle tree of Access Transparency events, kept for each eligible organization once Access Transparency is enabled for it and read through the Compliance API.

**Can I see an access sooner by polling the log?**
Not meaningfully. Events reach the Activity Feed within 2 business days of the access, and the log accepts an event only when it is eligible to be served. The log write does come first, so an entry may briefly precede its feed event. That short gap is expected.

**How often does a new checkpoint appear?**
Anthropic publishes one of these signed commitments whenever the log grows.

**Why did my inclusion proof request fail right after I saw the event?**
No published checkpoint covered the event's position yet, which yields `404`. Coverage normally follows very shortly, so retry after a short delay.

**What can I call?**
Six read-only endpoints sit under `https://api.anthropic.com/v1/compliance/transparency_log/`. `GET /checkpoint` gives the latest signed checkpoint and `GET /keys` the verifier key set. `GET /inclusion` proves one event, while `GET /consistency` links a checkpoint you hold to the latest. `GET /tile/{level}/{index}` returns a Merkle hash tile, and `GET /tile/entries/{index}` returns an entry bundle of leaf bytes.

**Must I rely on Anthropic's proofs?**
No. The two proof endpoints save you work, but tiles contain enough to compute every proof, and checkpoints, tiles and entry bundles use the exact C2SP tlog-tiles wire format. When you do call a proof endpoint, verify its hashes against a signed checkpoint.

**If we turn Access Transparency off and on again, do we get a fresh log?**
You get the same one. Nothing is deleted when an organization stops, the existing endpoints keep serving the log in the meantime, and re-enabling continues it.